Every time Ahmed revises his customer-list cleanup skill, he asks a language model to count the rows in the cleaned file and confirm that the JSON parses. He repeats the same request each round and isn't sure he can trust the counts.

For Agent Skills evals, there are two ways to grade assertions, the verifiable statements about what an output should contain. The simplest is to give the outputs and assertions to an LLM and ask it to evaluate each one. For assertions that code can check, such as valid JSON, correct row count, or a file existing with expected dimensions, a verification script is the better tool. Scripts are more reliable than LLM judgment for mechanical checks, and they are reusable across iterations.

Ahmed writes one script for the row count and JSON validity and leaves the remaining assertions to the LLM.